**A countdown that shouldn't freeze**

A climbing-gym chain's agent reviews route-setting logs from every location. The staff app shows "time left" for the background job and freezes that countdown whenever the job pauses or waits for the app to respond. One job died while the display still showed time to spare.

In Claude Managed Agents (beta), the job is a workflow run, the execution of a program the agent wrote to run many agents. Each run has a lifetime limit, which the agent can set when it starts the run. Time spent waiting on your client counts toward it, and a pause doesn't stop it from passing. A run that reaches the limit, even while paused, ends with this `result` on `workflow_run.status_ended`:

```json
{"type": "error", "error": {"type": "timeout_error", "message": "..."}}
```

The countdown should keep ticking through pauses and waits alike.